**File format for custom security scan instructions**

A custom security scan instructions file, which adds vulnerability categories to the Claude Code Security Reviewer Action's audit, should follow the same format as the action's default categories. Each category starts with a descriptive header in bold, written as `**Category Name:**`. A bulleted list follows it, naming specific vulnerabilities or patterns to check for in clear, actionable descriptions.

```
**Category Name:**
- Specific vulnerability or pattern to check
- Another specific issue to look for
- Detailed description of what constitutes this vulnerability
```